On Amazon Bedrock, the beta for compaction and preserved thinking runs through the Messages API and reaches four models: Claude Fable 5.1, Claude Opus 5.5, Claude Sonnet 5.5 and Claude Haiku 5.5. The feature lets thinking blocks stay valid in turns kept after the API summarizes earlier messages. Bedrock's list is shorter than the Claude API's nine, leaving out the Mythos models along with Claude Fable 5.2, Claude Opus 5.6 and Claude Sonnet 5.6.